**Aren't Claude's Agent Skills just saved prompts with a fancier name? I paste the same instructions into every conversation and it works.**

They differ in scope and in how they load. A prompt is a conversation-level instruction, suited to a one-off task, which is why you find yourself pasting it again each time. An Agent Skill is a reusable package of instructions and optional resources that loads on demand.

On-demand loading removes the repetition you describe. Guidance placed in a Skill does not have to be restated across conversations, because Claude loads it when it is needed. A prompt remains the natural choice for a task you will do once, while guidance that recurs from one conversation to the next fits a Skill.